**Q: I have the Slack × Claude Managed Agents quickstart working on my laptop through ngrok. What do I do about the tunnel when I go to production?**

Replace it with a real deploy. The production notes in `skill.md` for this webhook bridge (`managed-agents/slack` in the anthropics/claude-quickstarts GitHub repository) say that nothing else changes for that step. During local development, `ngrok http 3000` supplies a public URL so that two webhooks can reach the bridge: Slack's @mention events at `/slack/events` and Anthropic's session events at `/managed-agents/webhook`. The same notes list separate production changes for other situations: running several instances, serving several Slack workspaces, and supporting threaded conversations.